**Troubleshooting MCP connections in self-hosted Claude Managed Agents**

Model Context Protocol (MCP) servers give agents tools for other systems. The following symptoms come from the settings of your self-hosted server.

**Saving the agent returns `400` with `MCP server URL host "{host}" is not allowed`.** The host in the agent's MCP server URL isn't on the allowlist. Compare it with the entries in `mcp.allowed_hostnames` in the settings file. Matching is exact, so a listed hostname doesn't admit its subdomains. Add the name, apply the change, and save again.

**The agent saves, but its MCP tools are missing.** Look up what the hostname resolves to. By default the server uses only public addresses for an allowed name, so a name with only private addresses produces this result. For an address in `10.0.0.0/8`, `172.16.0.0/12`, or `192.168.0.0/16`, and DNS records that you control, list the name in both places and apply the change:

```yaml
mcp:
  allowed_hostnames:
    - mcp.internal.example.com
  private_hostnames:
    - mcp.internal.example.com
```

The `private_hostnames` entry never carries a port.

**The server refuses an `mcp_oauth` vault credential.** This credential holds the tokens for an OAuth MCP server, and it is accepted only when the server has an encryption key or a secret manager. The Kubernetes and Docker Compose installs set the encryption key, so check for one of the two if you installed another way.

**An OAuth MCP server works at first and then the agent loses access.** The access token may have expired without a refresh. Refreshing requires the token endpoint's exact hostname in `mcp.allowed_hostnames`.